"Is this configuration correct?" is a confirmation question with three possible answers: Yes saves and applies the configuration, No starts over, and Modify edits specific settings. An example Claude Code slash command asks it through AskUserQuestion, a tool for prompting users with choices, after displaying the complete configuration. The step is the final review, the fourth phase of the Build Configuration Incrementally pattern in `interactive-commands.md`, a reference in the command-development skill of the plugin-dev plugin in anthropics/claude-plugins-official.